Less need for complex prompt engineering is the benefit Anthropic claims for a memory shared among threads, the sessions that do a project's work. Each thread both contributes to that memory and uses what is in it. The intended kind of work has more than one part and takes longer than one reply, which Anthropic calls long-running or agentic workflows. This shared memory is a feature of the redesigned Claude projects launched in beta in Claude Code.